**Viewing and changing permission rules in Claude Code for VS Code**

To see which Allow, Ask and Deny rules apply to a Claude Code session in VS Code, type `/` in the extension's prompt box and choose **Permissions**; this needs extension v2.1.269 or later. Adding and removing rules works for three places: user settings, project settings and local settings. A rule from elsewhere, for instance managed settings or an approval you gave for the current session only, is not editable there.